**Q: I'm new to this and want Claude Code Action to run on its own, say as a scheduled job, without somebody typing @claude in a comment first. How do I turn that on in v1.0?**

Provide a `prompt` input. Claude Code Action v1.0 detects its mode automatically, and when `prompt` is present it runs in automation mode. In that mode the action executes immediately, without waiting for @claude mentions, which suits scheduled tasks and PR automation. There is no `mode` input to set by hand as there was in v0.x. This example automates a pull request review:

```yaml
- uses: anthropics/claude-code-action@v1
  with:
    prompt: |
      REPO: ${{ github.repository }}
      PR NUMBER: ${{ github.event.pull_request.number }}

      Review this PR for security issues
    anthropic_api_key: ${{ secrets.ANTHROPIC_API_KEY }}
```